Escaped quotes in a hand-written JSON string keep breaking for a developer who onboards new hires with a code-explaining agent. She only wants to post an opening request to its Claude Managed Agents session.

The Anthropic CLI lets her skip the JSON: `ant beta:sessions:events send` reads a YAML body from stdin, and a heredoc supplies it.

```sh
ant beta:sessions:events send --session-id "$SID" > /dev/null <<'YAML'
events:
  - type: user.message
    content:
      - type: text
        text: Summarize the repo README
YAML
```

The body's top-level key is `events:`, a list. The kickoff entry has `type: user.message` and a `content` list whose item pairs `type: text` with the `text` to send. `$SID` is the session ID. If she also wants to watch the reply with `ant beta:sessions:events stream`, she has to open that stream before sending.